A school timetable app derives its tool inputs from spreadsheet column headers, producing fields like `Room #` and `Teacher name (primary)`. The developer wants a Claude agent to book classrooms through these tools.

In Claude Managed Agents (beta), a tool run by the developer's own code is a custom tool, and its arguments are described in `input_schema`. Property names there may use letters, digits, underscores, dots, and hyphens, with a length of 1 to 64 characters. Spaces, `#`, and parentheses are outside the allowed set, so both headers need new names:

```json
{
  "type": "object",
  "properties": {
    "room_number": { "type": "string", "description": "The room to book" },
    "teacher.primary-name": { "type": "string", "description": "Primary teacher" }
  },
  "required": ["room_number"]
}
```

This rule differs from the one for the tool's own `name`, which allows up to 128 characters and does not permit dots.